The tool panel, the page in Anthropic's computer-use-best-practices quickstart (claude-quickstarts repository) for running tools by hand, makes its screenshots clickable. A click fills the nearest `coordinate` field with the image-pixel position that was clicked and also displays the matching screen-pixel position. According to the quickstart's README, this is "the fastest way to sanity-check coordinate scaling." The panel shows a red banner when the macOS Screen Recording or Accessibility permission is missing.